**Q: Can Terraform tell me who created or last changed one of our Anthropic service accounts?**

It can tell you the actor's ID. In the Anthropic Terraform provider, each entry in `items` from the `anthropic_service_accounts` data source has three attributes for this. `created_by_actor_id` identifies the actor that created the service account, `updated_by_actor_id` the actor that last updated it, and `archived_by_actor_id` the actor that archived it. Each is a read-only String holding a tagged ID, prefixed `user_` or `svac_`.

```hcl
data "anthropic_service_accounts" "all" {}

output "creators" {
  value = { for sa in data.anthropic_service_accounts.all.items : sa.id => sa.created_by_actor_id }
}
```

Archived accounts are included only when the `include_archived` argument is true; it defaults to false.